**Preparing a project from the command line**

A platform engineer at a property-management company is readying a Google Cloud project for a bot that sorts tenant maintenance requests. She prefers a terminal command to clicking through menus, and she wonders whether it belongs in the script that runs on every deployment.

Claude Models on Google Cloud (Anthropic managed), the Anthropic-run Claude API, requires two services on the calling project. A single `gcloud` command turns on both:

```bash
gcloud services enable claude.googleapis.com \
  anthropic-managed-claude.cloudpartnerservices.goog \
  --project=my-project-id
```

She substitutes her own project ID for `my-project-id`. Enabling is a one-time step for each project, so the command doesn't need to run with every deployment. A teammate who would rather use the Google Cloud console can enable the same two services from the Claude page or from **APIs & Services**.